Pro, Max, Team, and Enterprise are the four paid Claude plans, any one of which meets the plan requirement for learning Cowork through Claude Academy. A second item, the Claude desktop app, is needed specifically for lessons in which Claude works on folders stored on the learner's own computer. Both prerequisites belong to the course titled "Introduction to Claude Cowork."